**How far to turn up a Q&A agent on Claude Fable 5.2 or Claude Mythos 5.2**

For a Claude Managed Agents (beta) agent that handles questions singly, running the model at more than its default level is an advised step toward better answers. On Claude Fable 5.2 and Claude Mythos 5.2, anything beyond `high` needs a measured improvement to justify it. The setting in question is effort, and it sits beside the model ID on the agent's model field:

```
model: {"id": ..., "effort": ...}
```